# Troubleshooting: Claude Code warns about subagent descriptions

**Symptom.** After you add several custom subagents, Claude Code shows a warning about the size of their descriptions.

**Background.** Subagents are specialized assistants that take on side tasks, such as digging through logs or search results, in their own context and return just a summary to the main conversation. Each one has a `description` field and a system prompt.

**Cause.** The descriptions of your subagents, added together, have gone past 15,000 tokens. Built-in subagents are left out of this total, so the excess comes from the other subagents.

**Why the size matters.** Claude reads each description to decide when to delegate a task, and descriptions take up context. A system prompt behaves differently: it loads only when its subagent runs. Long descriptions therefore spend context, which is the resource that subagents are meant to save.

**Fix.**

1. Find the subagents with the longest `description` fields.
2. Cut each description down to a short, clear statement of what the subagent does and when to use it.
3. Move the removed detail, such as checklists and output formats, into that subagent's system prompt.

**What to keep.** Short must still be clear. The description is what Claude uses to choose a subagent, so keep the words that identify the task.

**What trimming does not change.** Each subagent still runs in its own context window with its custom system prompt, specific tool access, and your permission rules. Its requests are its own, and they still draw on the same usage limits as your main conversation.